A support lead named Tomás answers the same question every week about how to use his company's invoicing web app. He would like a tutorial video for customers, and he wonders how much he would have to prepare himself, especially the words to be spoken.

The listing for Screen Browser, a plugin in the Claude marketplace, describes how the work is divided. The user starts in one of two ways: "Give your AI the app's address, or let it read your code." The AI then writes the script. After that, Screen Browser records the video and hands it back.

By the listing's account, Tomás's part is supplying the starting material. He can give the AI the invoicing app's address, or he can let it read the app's code. The script is the AI's job, and the recording is done by Screen Browser.